When a component or app that embeds a Zoom meeting through the Meeting SDK's Web Client View is torn down, its listeners and subscriptions should be removed, and the meeting should be left with SDK resources released cleanly. Ahead of release updates, the quarterly version enforcement windows need another look. The Zoom plugin in Anthropic's knowledge-work-plugins repository gives this guidance in the cleanup and upgrade step of its Web Client View 5-Minute Preflight Runbook.